**Q: Is clicking "Join" for the Development Partner Program in Claude Console the whole process, or is there something to accept?**

There is something to accept. After you click "Join" in the Development Partner Program section under Settings > Privacy controls in Claude Console, you are asked to agree to Anthropic's Service Specific Terms for the Development Partner Program. This flow is for accounts on prepaid billing, and it is meant for an admin who is authorized by the organization to enter into agreements. The program itself is voluntary and lets Anthropic use your organization's Claude Code sessions to improve its services, including model training. You can disable participation at any time, but previously shared data is retained for up to two years.